Four questions test whether a stock price tool for the Claude API is explained well enough. What does it do? When should it be used? What data comes back? What does the `ticker` parameter mean? A `get_stock_price` tool summarized as "Gets the stock price for a ticker.", with `ticker` declared only as `{"type": "string"}`, is too brief, and Claude is left with many unanswered questions about how the tool behaves and is used. A good tool `description` answers all four.